Claude for Foundation Models, the Swift package for using Claude through Apple's Foundation Models framework, has two rules for outside contributions. Bug reports are welcome, and the channel for them is GitHub issues. External pull requests are not being accepted during the beta period. The issue tracker is part of the package's repository, located at https://github.com/anthropics/ClaudeForFoundationModels.